**How do I fetch a single thread from a Managed Agents session on Bedrock?**

*I have a session running through Amazon Bedrock and I only want to look at one of its threads. What's the call?*

Use the Get Session Thread (Amazon Bedrock) endpoint, which is part of the beta Managed Agents interface in the Claude API. It is a GET request whose path names both the session and the thread:

```
GET /anthropic/v1/sessions/{session_id}/threads/{thread_id}
```

A thread is one execution thread inside a session, and this call returns that single thread. Note that the Bedrock path begins with `/anthropic/v1/`, followed by `sessions`, the session's ID, `threads` and the thread's ID.